Deeplink generation appears twice in the Zoom Marketplace API. One endpoint takes the app's ID in its path, `POST /marketplace/apps/{appId}/deeplink`, and generates a Zoom App deeplink under the operation ID `GenerateZoomAppDeeplink` in the App tag. The other, `POST /zoomapp/deeplink`, has no ID in its path and is the sole member of the Apps tag. The Zoom plugin's `marketplace-apps.md` summarizes it as "Generate an app deeplink" and names it `generateAppDeeplink`.